**Our storage layer cuts long strings and re-wraps lines before saving. Could that explain a 400 when we replay a Claude Fable 5.1 conversation, even though system, tools and user turns are identical?**

It could, if the cutting or wrapping touches thinking text. In the Claude API a modified `thinking` block is its own 400 error, so a block stored with truncated or re-wrapped text fails the request when it is replayed.

This is distinct from an edit to the earlier conversation. Preserved thinking on Claude Fable 5.1 compares the system prompt, tools and messages before a block with what its `signature` recorded, and here those may all match while the block itself has changed. Exempt thinking blocks from that processing and replay them verbatim.